When a Claude Enterprise organization wants connector usage aggregated over many days, with one row per entity for the entire period, the Claude API's Get Connector Usage endpoint offers rollup mode. The caller, using an API key scoped `read:analytics`, supplies the first day of the range (included in the results, in UTC, as YYYY-MM-DD, 2026-01-01 or later) and leaves out `date`. The optional parameter that turns rollup mode on is `starting_date`.

```
GET /v1/organizations/analytics/connectors?starting_date=2026-02-01&ending_date=2026-03-01
```